A platform team lead wants Claude Code kept away from secret files across the company, without developers confirming every routine build command, and without anyone loosening the rules locally.

Anthropic's AI-native SDLC playbook (August 21, 2026) gives example managed settings for a regulated enterprise, deployed via MDM or the admin console, which engineers cannot edit or override. The relevant excerpt:

```json
{
  "permissions": {
    "deny": [ "Read(.env*)", "Read(./secrets/**)", "WebFetch", "Bash(curl *)", "Bash(wget *)" ],
    "allow": [ "Bash(git *)", "Bash(make build)", "Bash(make test)", "Bash(make lint)" ],
    "disableBypassPermissionsMode": "disable"
  },
  "allowManagedPermissionRulesOnly": true
}
```

`permissions.deny` keeps secrets out of the agent's context and blocks arbitrary network egress through tools. `permissions.allow` pre-approves the safe inner loop so the deny list doesn't become prompt fatigue. Setting `disableBypassPermissionsMode` to `"disable"` together with `allowManagedPermissionRulesOnly` means no engineer, project file or command-line flag can widen the rules. The playbook calls these settings a starting point to tailor.